# Design note: what /ship sends out, and where you can stop it

Claude Code's `/ship` acts as you when it commits, pushes, and opens a pull request. Several things leave your machine in that process, and each has its own control.

**The commit message.** Claude writes it from the conversation in the current session, which is why a change made with Claude should be shipped from the same session. The message is readable by anyone with access to the pull request.

**The commit and the push.** In a terminal, each is announced by a line that ends `(esc to cancel)`. The line doesn't wait for approval. Pressing `Esc` within a few seconds cancels, and otherwise `/ship` moves ahead on its own.

**Files that look sensitive.** In a repository that isn't public, an uncommitted file whose name suggests a secret, such as `.env`, causes `/ship` to commit and push nothing itself. The check covers names only, so inspect file contents yourself.

**Existing pull requests.** `/ship` can add to your own open pull request, though it doesn't commit your changes in some cases. A bitbucket.org user should turn off auto-merge first, or the push could merge unreviewed. When the open pull request belongs to another person, `/ship` itself neither commits nor pushes your work. A skipped push isn't a lasting hold: if a watch follows, in which Claude keeps working on the pull request, unpushed commits can travel with Claude's next push.

**Credentials.** A connected self-hosted server receives your saved password or token through its web API, from both `/ship` and `/steward`, so connect only one you trust. Changing `yes` to `no` under `codeHostReads` in `~/.claude.json` ends that.